**Q: How do I tell if prompt caching is working in my Claude Code session?**

Run `/cost`. Claude Code 2.1.251 (August 28, 2026) added a prompt-cache line to that command's output, reported per session. The line showed four things: the hit ratio, the misses, the tokens re-cached, and whether the cache was warm or cold.

For people who script their status line, the same release added a matching `prompt_cache` object that status line scripts can read. If `/cost` shows no cache line, check with `claude --version` that you have 2.1.251 or later.